Olumide designs firmware tooling and has sketched an org chart for his Claude Code helpers: one coordinator, three middle managers, and under each manager a small crew that the manager recruits itself.

That hierarchy can't be built with Claude Code agent teams, the experimental feature enabled by setting `CLAUDE_CODE_EXPERIMENTAL_AGENT_TEAMS=1`. An agent team consists of a lead, which is the main session that assigns tasks and synthesizes results, and teammates, which are independent Claude Code instances. Teams cannot be nested. A teammate cannot spawn teammates of its own, and only the lead can manage the team.

If one area of Olumide's project needs more hands, the request goes to the lead, which spawns the additional teammate into the same single team. There is no hard limit on the number of teammates, though token costs scale linearly and 3-5 teammates is the suggested start for most workflows.